**Running a threaded Claude conversation from C#**

A C# application with a long chat can stop uploading the whole history on every turn by using the Claude Messages API's message threads (beta). From version 13.2.0, the `Anthropic` package has a helper that manages the thread. Setup has two details to get right: the creating call is an extension method that lives in `Anthropic.Helpers.Beta`, and `Messages` must be set in its parameters even when it is empty (`Messages = []`). Turns then go out through an awaited call.

```csharp
// Create the helper
client.Beta.Messages.Thread(new ThreadCreateParams { ..., Messages = [] })

// Send a turn on the helper
await thread.Send(...)
```